A translation agency's developer, Emre, has added a new job to his Claude pipeline on Amazon Bedrock: checking terminology across long technical manuals. Paragraphs of the model's working-out now come back with each answer, and they look impressive enough that he is ready to leave the setting on.

Those paragraphs come from extended thinking, which gives Claude time to reason before its final response. Seeing reasoning text appear is no substitute for evaluations. Every thinking token is paid for, so the question is whether the answer is better than what Emre gets without thinking.

Whenever extended thinking is enabled on a new task, two steps come before deciding that the setting stays. Emre should read the reasoning content on a few representative requests, and then re-run his evaluations. On Claude Opus 5 and Claude Sonnet 5, reading the reasoning requires `display` set to `summarized`.